**Interview prep: "How current is the model's knowledge, and what does newer cost?"**

*Interviewer:* Define the reliable knowledge cutoff of a Claude model.

*Strong answer:* It is the date through which the model's knowledge is most extensive and reliable. Claude Opus 5.6 and Claude Sonnet 5.6 reach October 2026. Claude Fable 5.2 and Claude Haiku 5.5 reach June 2026.

*Interviewer:* So the most expensive model has the latest cutoff?

*Strong answer:* No. Claude Fable 5.2 has the highest base price of the four, $8 input and $40 output per million tokens, yet it has the earlier date. Claude Opus 5.6, at $4 / $20, and Claude Sonnet 5.6, at $2 / $10, have the later one. For latency, Claude Sonnet 5.6 is rated Fast and the other two Moderate.

*Interviewer:* Does Claude Haiku 5.5 have a separate training data cutoff?

*Strong answer:* It has one, and it is also June 2026. The model takes text and images as input and returns text.

*Interviewer:* Suppose we move a job from Claude Haiku 5.5 to one of the larger three. What stays the same?

*Strong answer:* The size limits do: all four offer a 1M token context window and 128K max output. The effort parameter, which steers how much the model thinks, keeps its Claude API default of `medium` on Claude Sonnet 5.6 and Claude Opus 5.6. On Claude Fable 5.2 the default is `high`. I would also check any other candidate model for a listed default effort, because a model without one doesn't support the parameter.